**Q: Months ago we put a hook in the managed settings file on our SSH servers for Claude Desktop, and it tested fine. Now IT is rolling out server-managed settings. Nothing changes for the hook, I assume?**

That assumption isn't safe. By default, Claude Code selects one managed source by rank and ignores most keys in lower-ranked sources, so a new source can change which settings apply on the remote machine.

Whenever you start to deliver server-managed settings or a Claude Code mobile device management (MDM) policy after adding a hook, recheck how the managed settings combine and confirm that Claude Code still applies the source holding the hook. Then test again: start a new Claude Desktop SSH session and try a harmless action that the hook should block.